`cobrowsesdk-auth-endpoint-sample` is Zoom's official sample of a server-side token endpoint, and the quick start of the zoom-cobrowse-sdk skill uses it to generate JWTs for the Zoom Cobrowse SDK. Setup means cloning the repository, running `npm install`, writing a `.env` file with `ZOOM_SDK_KEY`, `ZOOM_SDK_SECRET` and `PORT=4000`, and running `npm start`.

```bash
git clone https://github.com/zoom/cobrowsesdk-auth-endpoint-sample.git
cd cobrowsesdk-auth-endpoint-sample
npm install

# Create .env file
cat > .env << EOF
ZOOM_SDK_KEY=your_sdk_key_here
ZOOM_SDK_SECRET=your_sdk_secret_here
PORT=4000
EOF

npm start
```